Writing to no system of record is what allows one chain in Claude for Manufacturing to run on a schedule with no approval gate. That chain only reads data and produces a page, and the dashboard it publishes goes to the user's own Claude artifact store, which also does not count as a system of record. On that basis the skill calls itself safe to run unattended and says that no other chain in the build should ever be scheduled. This single scheduled, ungated chain is `morning-plant-pulse`.